The Jetpost plugin's listing in the Claude marketplace has a "Great for" line naming seven kinds of use. They are daily standups and status updates, meeting notes, project briefs, research write-ups, client updates, team announcements, and AI handoffs between Claude, ChatGPT and other assistants. These are the listing's own recommendations for Jetpost, which it presents as a shared inbox for a user, their team and their AI.